Google Cloud (Anthropic managed) exposes the Claude API's beta Archive a Credential endpoint under `claude.googleapis.com`. The URL holds the Google Cloud project, the location `global` and the workspace ID, followed by `/invoke` and then the vault path. A `POST` to this address archives the credential `$CREDENTIAL_ID` stored in the vault `$VAULT_ID`:

```
https://claude.googleapis.com/v1/projects/$ANTHROPIC_GOOGLE_CLOUD_PROJECT/locations/global/workspaces/$ANTHROPIC_GOOGLE_CLOUD_WORKSPACE_ID/invoke/v1/vaults/$VAULT_ID/credentials/$CREDENTIAL_ID/archive
```